For finding the right Twilio API, parameters and code samples in Claude or Claude Code, the Claude marketplace offers a plugin with a pair of tools. One is named `twilio__search` and the other `twilio__retrieve`, both written with a double underscore. Those two tools make up the full tool list of the Twilio plugin, as shown at claude.com/marketplace/plugins/twilio.